**Splitting an MCP App's interface into markup and host communication**

An interactive interface for a Model Context Protocol (MCP) server needs something to display and a way to exchange messages with the host that renders it, such as Claude. MCP Apps covers these needs with two pieces. Markup goes in an HTML page, and the messaging logic goes in a TypeScript module built on the `App` class. The "Build an MCP App" guide names them `mcp-app.html` and `src/mcp-app.ts`, and joins them with this line in the HTML:

```html
<script type="module" src="/src/mcp-app.ts"></script>
```